Getting `onSessionJoin` and other Zoom Video SDK callbacks to fire on Windows takes a message loop that retrieves, translates and dispatches Windows messages, using `PeekMessage`, `TranslateMessage` and `DispatchMessage`. The location matters as much as the loop itself, because it has to run on whichever thread called `joinSession()`. This is the fix recommended in `windows-message-loop.md`, the Windows Video SDK troubleshooting guide in the Zoom plugin for Claude, which treats the loop as mandatory rather than optional.